**Claude asked to click `ref_3`, but the page changed and that element is gone. What should the result look like?**

Send an error result that names the reference and says how to recover. In the browser use tool on the Claude API (`browser_toolset_20260801`), an element reference such as `ref_3` identifies an element on the page. When your executor finds that a reference is stale or doesn't recognize it, return this shape, with the `tool_use_id` of the failed call:

```json
{
  "type": "tool_result",
  "tool_use_id": "toolu_01D7FLrfh4GYq7yT1ULFeyMV",
  "toolset_name": "browser",
  "is_error": true,
  "content": "Error: ref_3 is stale or not found on the current page. Re-read the page to get fresh references."
}
```

Keep `toolset_name` set to `browser`, and leave out the `browser_state` block, which error results never carry.